LinkedIn Ads by Markifact is a plugin listed in the Claude marketplace. Its listing gives it three jobs, all carried out inside Claude: creating LinkedIn Ads, managing them, and reporting on them. The work is done through a component that the listing calls Markifact's LinkedIn Ads MCP, and any change it prepares is held until the user approves it.